Post a CSV in a Slack channel that has no connections set up, tag `@Claude`, and Claude Tag can still return a chart, because it writes and executes code in its sandbox. Turning a long thread into a doc works the same way. Reading the thread, the channel history and pinned items needs no wiring either, and neither does searching workspace content. These abilities form the baseline shared by all Claude Tag sessions.